Waiting tool calls can outlast a `user.interrupt` in Claude Managed Agents (beta). A thread of a dynamic workflow run might still have a call waiting on the client, and each such call needs an answer. A call that asks for confirmation is cancelled by denying it. An allowed custom tool call is cancelled by sending a result with `is_error` set to `true` and a text in `content` that says why.